Headstart is an AI-native software development company and the subject of a Claude Platform customer case study published by Anthropic. The case study reports that Headstart uses Claude to deliver enterprise software projects in weeks instead of months while maintaining high security standards. Nicole Hedley founded the company in December 2022, and it went all-in on Claude after the release of Claude 3.5 Sonnet.